Comparing several open tabs, moving a page's details into a doc, note, or form, and watching Claude go through a site task one step at a time are all jobs that come up while you are already browsing. They call for Claude to sit next to the page, see its contents, and read, click, type, navigate, or fill forms without you leaving the browser window. On paid plans, the Claude in Chrome side panel provides this. Clicking the toolbar's Claude icon brings it up, and it remains on screen as you browse.